A marketplace repository with three plugins needs three separate submissions to the Claude plugin directory. The developer runs **Validate** in the developer portal for one plugin folder (a folder containing `.claude-plugin/plugin.json`), submits it, and repeats those steps for each of the others. Trying to send several plugins together doesn't work. At **Submit for review** the portal blocks the attempt, and the finding is titled **Pick one plugin first**.